Tobias maintains a research helper for a small newsroom. It usually works from local files, but partway through some conversations he wants to let it search the web, up to three times.

Web search is a server tool, and the Anthropic Go SDK's tool runner adds those mid-conversation with `AddToolParams`, which sends a definition exactly as given:

```go
runner.AddToolParams(anthropic.BetaToolUnionParam{
	OfWebSearchTool20250305: &anthropic.BetaWebSearchTool20250305Param{MaxUses: anthropic.Int(3)},
})
```

The requests need the `inline-tools-2026-09-15` beta, which Tobias must put in `Betas` himself.

He should not use this method for client tools, the ones his own Go code executes. The runner never runs a client tool added through `AddToolParams`. A call to it receives the same "not found" error result as a call to an unknown tool, and if the runner had been running a tool under that name, it stops running it straight away. `AddTools` is the method for tools that the runner should execute.